**Can we stop staff from pulling their personal Claude chats into our new cloud-provider desktop setup?**

Yes. When you move from Claude Enterprise to Claude Desktop on 3P (the desktop app running inference through a third-party provider), set `allowedOrganizationUuids` to your organization's ID. Users can then import history only by signing in, and only from the organizations on the list. Personal accounts are refused. The list also turns off import from a file and import from earlier sessions on the computer.

It needs Claude Desktop 2.26454.0 or later, and older releases ignore it. Before you set it, decide whether people who did work in personal accounts should bring that history in.